**`inputSchema` constraints in the TypeScript MCP SDK**

`inputSchema` is the part of a tool's configuration that defines its arguments in a TypeScript Model Context Protocol (MCP) server. Constraints written there, such as `.min(-90)` or `.max(180)`, have two effects. They become part of the schema that clients see, and the SDK enforces them: a call that breaks a constraint is rejected before the tool's own code runs. The weather example's `get_forecast` tool bounds its coordinates like this:

```typescript
inputSchema: z.object({
  latitude: z.number().min(-90).max(90).describe("Latitude of the location"),
  longitude: z.number().min(-180).max(180).describe("Longitude of the location"),
}),
```